**Q: Our guest channel is on Full access in Claude Tag, which should mean no limits. Why won't Claude search Slack or summarize a different channel for me there?**

**Full access** doesn't lift that restriction. In any Slack channel that includes a guest, whatever the value of **How should Claude work in channels with guests**, Claude won't search the workspace, look up people or channels, or read channels other than the one it's in.

The results could include content that the guests can't see in Slack, and guests can read what Claude posts in the channel. Claude doesn't search private channels for the same reason. To have Claude search, look someone up or read another channel, ask from a channel without guests.